Consider an extraction job on Claude Opus 5.6 whose schema demands an invoice date, run against a document that has no date. Under structured outputs or strict tool use, Claude Opus 5.6 can fabricate a date, or its response can miss the schema, and sending the request again might not solve it. Asking for an empty result in the prompt is not enough when the schema forbids one. The remedy is a schema change: the field becomes optional, or it accepts `null`.